`run_sql(sql)` is the Python helper that the Claude Cookbook guide "Text to SQL with Claude" (September 23, 2024) uses to test SQL written by Claude. It connects to the SQLite file at `DATABASE_PATH`, executes the query through pandas with `pd.read_sql_query(sql, conn)`, closes the connection and returns the query result.

```python
import sqlite3
import pandas as pd

DATABASE_PATH = "data/data.db"

def run_sql(sql):
    conn = sqlite3.connect(DATABASE_PATH)
    result = pd.read_sql_query(sql, conn)
    conn.close()
    return result
```